**Q: I figured the deep-analysis tools in the CoinMarketCap plugin for Claude were Bitcoin-only. Am I right about that?**

No. The CoinMarketCap plugin's tool list in the Claude marketplace has three tools with "deep_analysis" in their names, and only one is named for BTC: `btc_deep_analysis`, `altcoin_deep_analysis` and `majors_deep_analysis`. The price move attribution tools also come in a BTC and an altcoin version, `btc_price_move_attribution` and `altcoin_price_move_attribution`. The list additionally includes `daily_market_overview` and `perp_contract_analysis`. All seven are tools of CoinMarketCap MCP, which the listing describes as providing professional tools for comprehensive cryptocurrency market analysis.